**Our gateway wants the model name in the URL path. How do I express that in a self-hosted Claude Managed Agents config?**

Put the placeholder `{model}` in `inference.gateway.url`. That setting, also available as `CMA_INFERENCE__GATEWAY__URL`, is the URL that receives model calls when `inference.provider` is `gateway`. The placeholder marks where the model ID goes with two request formats, `bedrock-invoke` and `vertex-raw-predict`, which you choose in `inference.gateway.format`.

`vertex-raw-predict` adds a rule about the ending: the URL must finish with `/{model}:rawPredict`. This fragment uses a placeholder host and path:

```yaml
inference:
  provider: gateway
  gateway:
    format: vertex-raw-predict
    url: "https://gateway.example.com/models/{model}:rawPredict"
```

The URL is required and has no default value.